**Best-performing UI option for the Zoom Video SDK on Windows**

Among the Win32, WinForms and WPF routes for building a Windows app on the Zoom Video SDK, the Zoom plugin's `video-sdk/windows` skill credits one with the best performance. In that route the app calls the SDK directly, with no C++/CLI wrapper in between, and the SDK draws video into the app's window handle (HWND) through the Canvas API. The route with those properties is the native Win32 app.